**Troubleshooting: an MCP server returns 401 with no metadata pointer**

**Symptom.** A Model Context Protocol (MCP) client sends a request without a token and receives 401 Unauthorized. The response has no WWW-Authenticate header, or the header is there but contains no `resource_metadata` parameter, and the client stops.

**Possible cause.** The client may assume the rule that held before SEP-985, a proposal created on 2025-07-16. The MCP spec then required servers to use WWW-Authenticate on a 401 to indicate the location of the OAuth 2.0 protected resource metadata, which carries the authorization server URL. SEP-985 proposed relaxing that requirement to align with RFC 9728, so under its design a missing pointer does not end discovery.

**Resolution under the SEP-985 flow.**

- Inspect the 401 first. A header that includes `resource_metadata` gives a URL, and the client fetches the metadata with a GET to that URL.
- Treat "no header" and "header without `resource_metadata`" the same way. In both cases the client requests this path from the MCP server:

```
GET /.well-known/oauth-protected-resource
```

- If that request also finds no metadata, the client has two options, which are to abort or to use pre-configured values.

**Why the client carries this work.** SEP-985 stated the tradeoff openly. Client developers accept more complexity because they need discovery logic for the absent-header case. Server developers are spared complex header injection and integrate more easily in distributed environments.

**Caveat.** SEP-985 has Final status and records the design as accepted, without later changes. Confirm requirements against the current MCP specification and its changelog.